A developer who has just finished an eval of a Claude app wants the score for each case and the conversation behind it. Scrolling through raw JSON in `results.jsonl` is the wrong route, because the `/claude-api build-eval` workflow of the claude-api skill treats that file as an implementation detail. Results are read in a generated HTML page, where every row links to its transcript. That page is the workflow's final deliverable, and its path is `.claude/hillclimb/<flow>/report.html`.